**A cabinetmaker's cut lists need a place to compute**

A woodworking app asks Claude to lay out cabinet parts on plywood sheets. Claude writes a short script for the arithmetic, and the developer has been renting and patching a virtual machine only to run those scripts and store their output files.

Claude Managed Agents (beta, header `managed-agents-2026-04-01`) makes that machine unnecessary. One entry in the agent's `tools` list grants the built-in toolset, shown here in Python:

```python
agent = client.beta.agents.create(
    name="Cut List Planner",
    model="claude-opus-5-6",
    tools=[{"type": "agent_toolset_20260401"}],
)
```

Built-in tools execute automatically inside the session sandbox, which handles bash, file operations and code execution. The developer no longer provisions a sandbox for agent-generated code, and no longer writes a dispatcher for those tools. Custom tools are the exception: the client still runs them when `agent.custom_tool_use` events arrive.